**A 150-word reply that points to the full page**

About 150 words, with 200 as the ceiling, is the length of the reply after a morning report run. That summary names `report-output/morning-report.html`, the single HTML file holding the complete page, which each run overwrites. Two cases change the reply. When no file can be written, the whole page is printed in it. When the user selects some sections or leaves some out, the requested sections appear there in full. The Claude for Manufacturing skill `daily-production-report` sets these output rules.